`DELETE /v1/organizations/plugins/{plugin_id}` can return `400 cmek_key_disabled` for a plugin in the library marketplace while a Claude Enterprise organization's customer-managed encryption key is unavailable. After that Plugins API response, the plugin still exists. Its skills have to be withdrawn from claude.ai before it can be deleted, and the withdrawal requires the key.